# Briefing for cost analysts: where prompt cache tokens land on the bill

Teams using prompt caching on the Claude API mark reusable prompt prefixes with `cache_control` breakpoints. Each breakpoint has a lifetime (TTL) of 5 minutes or 1 hour. When a request uses both, the API measures three token counts from the start of the prompt:

- `A` ends at the last cache hit and is 0 when nothing hits.
- `B` ends at the last 1-hour block after `A`, and equals `A` when no such block exists.
- `C` ends at the last `cache_control` block of any kind.

Tokens up to `A` bill as cache reads, `B - A` as 1-hour writes, and `C - B` as 5-minute writes. Whenever `B` or `C` exceeds `A`, that position missed.

| Breakpoints, in order | Cache charges |
|---|---|
| 1h hit, three 1h misses, 5m miss | Read, then 1-hour write, then 5-minute write |
| Four 1h misses, 5m miss | No read (`A` = 0); 1-hour write, then 5-minute write |
| 1h miss, 5m hit | `A`, `B` and `C` coincide; the cached prefix is all read |

Entries cached for 5 minutes carry two special rules. A hit on one is disregarded for `A` if a 1-hour block later in the prompt misses. Also, reading one restarts its 5-minute clock, and this holds even when the request has since changed to `"ttl": "1h"`.

Some requests show cache writes with no output at all. These are pre-warm calls, sent with `max_tokens: 0` to load a prefix before users arrive. They bill zero output tokens, yet they pay the write charge like any request if the prefix isn't already cached. The field `usage.cache_creation_input_tokens` shows whether a write took place.